**The argument to `$.ui.mount` for a pane**

`$.ui.mount`, which draws a render site in a Claude Code mod test, takes an object matching what Claude Code would pass to the mod's `ui.render` hook. For the pane of a mod named `hello-tabs`, that object carries `plugin`, `component`, `requestId`, `viewport`, `surface` and `props`. The `props` should be the ones Claude Code would send for that particular render site, and the type declarations list them for each site.

```typescript
const ui = await $.ui.mount({
  plugin: 'hello-tabs',
  component: 'Pane',
  requestId: 'hello-tabs',
  viewport: { columns: 100, rows: 30 },
  surface: 'terminal',
  props: {
    title: 'Hello tabs',
    isFocused: true,
    bodyColumns: 60,
    placement: 'inline',
    scroll: { offset: 0, bodyRows: 10 },
    view: {},
  },
})
```